**`"While that runs, draft the release note."` sets no order**

`"While that runs, draft the release note."` is the message that the Python async tools tutorial client for Claude Managed Agents (beta) sends right after it starts the deploy on a thread:

```python
threading.Thread(target=deploy, args=(event.id, event.input)).start()
send_message("While that runs, draft the release note.")
```

Sending it during the deploy doesn't guarantee that the draft arrives first. The stand-in for real deployment code sleeps for just 2 seconds, and it can finish before the agent has written the note.